In a code review at a sheet-music marketplace, a draft access rule lists only the service account's address. "It's the part people can read, so why add a long number?" asks the author, whose Cloud Run service needs the Claude API.

The draft is a federation rule for Workload Identity Federation, which trades a Google identity token for a short-lived Claude API access token. Such a rule should match two claims: `email`, the human-readable service account address, and `sub`, the account's opaque numeric unique ID.

```json
"match": {
  "audience": "https://api.anthropic.com",
  "claims": {
    "sub": "104892101234567890123",
    "email": "inference-worker@my-project.iam.gserviceaccount.com"
  }
}
```

Google never reuses the `sub` value. Pinning it protects the rule if the account is deleted and a new one is later created with the same email.